**I'm in Australia. Where do I raise it if I think Anthropic isn't meeting the local online industry standard?**

Anthropic has a reporting route for exactly this. Users in Australia can report concerns about Anthropic's compliance with the Digital Industry Standard, known as the DIS Standard, through a link in the Claude Help Center. Look for the article titled "Report a Concern: Australian DIS Standard compliance" and follow the reporting link near the top of it. That route is for concerns about Anthropic's compliance with the standard. If your problem is one particular response from Claude, you can instead click the "thumbs down" button on that response, which begins the process of reporting the content.